To gauge a campaign aimed at awareness, a marketer can ask how many people saw it (reach/impressions), whether brand conversations increased (brand mention volume), how the brand's mentions compare with competitors' (share of voice), how many people arrive at the site unprompted (direct traffic), and whether an audience is being built (social follower growth). This set is the awareness campaign table of success metrics in campaign-plan, a skill of the marketing plugin in Anthropic's anthropics/knowledge-work-plugins repository.